One repo and one agent is the starting point that Anthropic suggests for automating pull requests. The team connects a GitHub repo, puts a monthly spend limit in place, and checks the average cost per review from the Code Review agent before adding further repos. The second agent, PR Steward, begins in Manual mode, meaning a developer's comment starts it, and becomes on by default after it has earned the team's trust. These are the first two steps of adopting Claude Ship.